A shop owner reviewing a quote notices that the part needs several different cutters, yet the machining time looks as if the machine never stops to swap them. He asks whether the time is complete.

It is not, if the figure came straight from Fusion. According to the CAD adapter reference of the Claude for Manufacturing plugin, Fusion's `getMachiningTime` call returns cycle time per operation but ignores the tool-change time it is given. Passing a tool-change value into the call therefore does not put that time into the result. The reference's instruction is short: "add tool changes yourself." On the CAM path of the `quote-build` skill, which covers setups, operations, toolpaths and machining time, the per-operation cycle times come from `getMachiningTime`, and the time for tool changes is added separately on top of them.